Someone who wants to suggest an enhancement to the Model Context Protocol specification, or to give a view on a suggestion already under discussion, does so through a Specification Enhancement Proposal, known as a SEP. The order of steps is the same for authors and commenters: reading comes first, and opening a proposal or adding a comment comes second. The document to read beforehand is the MCP SEP guidelines. Proposing or commenting in this way is one of the forms of participation that the MCP roadmap lists.